Searching an endpoint list for a way to see what has been happening in her team's Zoom chat channels, a data analyst named Fatima gets two hits with identical descriptions. She cannot tell whether the entry was simply duplicated.

They are two separate endpoints. The Zoom plugin's Team Chat reference in anthropics/knowledge-work-plugins shows that the Zoom Team Chat API summarizes both as "List channel activity logs":

```
GET /chat/activities/channels
GET /chat/channels/{channelId}/activities
```

The first is `listAllChannelActivityLogs`, filed under the Chat Channels tag, and its path has no channel ID. The second is `listChannelActivityLogs`, filed under Chat Channels (Account-level), and its path takes a `{channelId}`. Fatima can tell them apart by path and operation ID. A nearby entry, `PATCH /chat/channels/events` (`PerformOperationsOnChannels`), does a different job: it performs operations on channels.